# Post-incident review: a release job that mishandled four Plugins API responses

A Claude Enterprise team publishes plugin versions from CI with the Plugins API, calling `POST /v1/organizations/plugins/{plugin_id}/versions`. The job resent every failed upload immediately, and over one week that single rule met four different failures.

**Monday, `400`.** A debug log had been packaged with the plugin. Content scanning was on, and the `message` said the files were too repetitive. The scan refuses a version when its files, unpacked together, come to more than 50 times the size of the archive Anthropic stores for it. Anthropic can change that ratio. Resending could not help. Deleting the log did, and shortening it would also have worked. Logs and data files are the usual culprits.

**Tuesday, `429`.** The job was far below the write limit, yet uploads were refused. An upload also gets `429` when the organization has gone past its content-scan rate, or when the service briefly lacks capacity for another upload. The capacity case applies to served-version changes and validations too. Each is handled by waiting the `retry-after` period and trying again.

**Wednesday, `409`.** Two pipelines uploaded at once. A conflicting upload in progress is one cause of `409`. The others are a name that is already taken and a version whose `content_scan` reads `processing`.

**Friday, `503`.** This status usually marks a temporary failure, but backoff retries are appropriate only for requests that are safe to repeat. An upload is not one of them: after a `500`, a `503`, or a lost response, it might already have been stored.

**Changes made.** The job now stops on `400` and on `413` (an upload body above 200 MB), sleeps for `retry-after` on `429`, and never resends an upload automatically after a `500`, a `503`, or a lost response.